**Q: Claude Tag won't save my custom connector for `api.atlassian.com`. I left Path prefixes empty because the form says it's optional. What am I missing?**

The path prefixes. Although the form marks **Path prefixes** optional, a Claude Tag connector on `api.atlassian.com` can't be saved without path prefixes for one site. On Atlassian's gateway, the cloud ID in a request's path chooses which Atlassian site the request reaches.

Look up your site's cloud ID at:

```text
https://<your-site>.atlassian.net/_edge/tenant_info
```

Then add `/ex/jira/<cloud-id>/` and `/ex/confluence/<cloud-id>/` under **Path prefixes**, with that same cloud ID in both, written in lowercase. Click **Connect** to save the connector.